Which deals need a follow-up, and what has happened so far in a customer relationship? A sales team can put these questions to Claude, and can also prepare better outreach based on real customer relationship management (CRM) context, when Claude is linked to the team's CRM by the Salesflare connector. Its Claude marketplace listing claims that sales teams work faster this way and stay grounded in the data they actually hold in Salesflare.